**What stops a stranger from sending our developers a `claude://` link that hooks their Claude Desktop up to some random server?**

Nothing prevents someone from writing a `claude://code/new` SSH link, so Claude Desktop restricts what such a link can do. The first limit is confirmation: Desktop asks the user to confirm before it selects the SSH connection that the link names.

Other limits apply as well. Prompt text from the link's `q` parameter is filled in but not sent, and the link doesn't bypass `sshHostAllowlist`, the managed settings key that limits SSH sessions to approved hosts. Ask your developers to check the host and folder before confirming. SSH links require Claude Desktop v2.110.0 or later.